**Reddit ad got rejected. Can Social Ads by OG show me why?**

Yes, rejection reasons are part of what it covers. The Social Ads by OG plugin for Claude has a component called `reddit-ads`, and its marketplace listing says it handles Reddit ad accounts, campaigns, ad groups and ads with their status and rejection reasons. That component also offers performance reports and change history. For making adjustments, the listing names pausing, budgets and edits, and it includes posts as well. Per the listing, account changes show a preview first.